# Code review: `if` conditions in a Claude Code hooks configuration

The change under review adds two `PreToolUse` command hooks to Claude Code, each filtered by `if`, the handler field that takes a permission rule.

```json
{
  "hooks": {
    "PreToolUse": [
      {
        "matcher": "Bash",
        "hooks": [
          { "type": "command", "command": "/path/to/guard.sh", "if": "Bash(rm *) || Bash(git push *)" }
        ]
      },
      {
        "matcher": "Edit",
        "hooks": [
          { "type": "command", "command": "/path/to/check-src.sh", "if": "Edit(src/**)" }
        ]
      }
    ]
  }
}
```

**Combined rules.** `if` accepts exactly one rule, and `||`, `&&` and lists aren't part of its syntax. Split the first handler in two:

```json
[
  { "type": "command", "command": "/path/to/guard-rm.sh", "if": "Bash(rm *)" },
  { "type": "command", "command": "/path/to/guard-push.sh", "if": "Bash(git push *)" }
]
```

**Directory depth.** The stated goal is to cover every `src` folder in the repository. `"Edit(src/**)"` reaches only the `src` directory in the working directory and the files below it. Use `"Edit(**/src/**)"` for a `src` at any depth.

**Enforcement.** The guard is meant to stop pushes, but Bash `if` matching is best-effort. `Bash(git push *)` names more than the command, so its hook also runs on input with `$()`, backticks or `$VAR`, and input that can't be split into subcommands runs the hook with no pattern applied. Put the deny in the permission system.

**Failure behavior.** Consider `onFailure`, which decides whether the triggering action proceeds when the hook fails. It takes `"continue"` or `"block"` and needs Claude Code v2.1.295 or later.